`### Machining data` is a site-scoped part of the Claude for Manufacturing plant profile. `quote-build`'s hours ladder and `rfq-to-quote`'s design step read it when a part has no current routing. It holds a machine-class table, cutting data by material and tool class, a variance flag threshold and a stale interval. SFM is surface feet per minute and ipt is inches per tooth. Example rows:

```markdown
| Machine class | Work centers | Cell | Setup hours | Tool change min | Basis |
|---|---|---|---|---|---|
| SAW | SAW-01 | CELL-A | 0.25 | - | measured |

| Material | Tool class | SFM | Chip load ipt | Basis |
|---|---|---|---|---|
| 4140 | face mill | 600 | 0.004 | assumed |
```